Adding an example and asking for uncertainty flags are two practices that improve a metrics narrative draft in Claude Cowork. For the first, drop an example you like into the working folder, the folder Claude reads from, and Claude matches its structure and voice. For the second, add "flag anything you're not confident about" to the prompt, which tells you where to look first when you review the draft.